A calendar assistant streams Claude Sonnet 5.6 responses through a proxy that gives up after ten quiet seconds. It also executes a `book_meeting` call as soon as some arguments appear. Users report dropped replies and one meeting booked with no end time.

Streaming structured outputs or strict tool use from Claude Sonnet 5.6 calls for two changes. Output comes in bigger chunks, and the gap between events can reach 30 seconds, so a short idle timeout like the proxy's must be raised. A tool call is also unfinished until its `content_block_stop` event arrives. When that event never comes, the assistant discards the call: it doesn't execute it and doesn't include it in the next request. A stream with such a call can close with an `error` event, which the client should be ready to handle.